**Porting notes: replacing the Python thread helper with raw HTTP requests**

A prototype built on the Python SDK's thread helper, `client.beta.messages.thread(...)`, is moving to a shell job that uses cURL. Message threads, the beta Claude API feature that stores a conversation briefly so that later requests send only new messages, work equally from cURL, the CLI or a plain SDK request. The job now takes over the helper's duties.

Each request needs `message-threads-2026-08-12` in its `anthropic-beta` header. The first body:

```json
{
  "model": "claude-opus-5-6",
  "max_tokens": 1024,
  "system": "You triage build failures.",
  "messages": [{"role": "user", "content": "The nightly build failed."}],
  "thread": {"type": "create"}
}
```

The second body uses the same `model` and points at the first response:

```json
{
  "model": "claude-opus-5-6",
  "max_tokens": 1024,
  "messages": [{"role": "user", "content": "Which step should I check first?"}],
  "thread": {"type": "continue", "previous_message_id": "<previous id>"}
}
```

Duties to reimplement:

1. **Omit `system` and `tools` after the first request.** The helper left them out automatically.
2. **Repeat the fixed fields.** Values such as `model` and `tool_choice` must match the create request, and the helper resent them each turn.
3. **Resume pauses.** After `stop_reason: "pause_turn"`, the prototype called `send()` with no messages (`Send()` in Go and C#, `send_message()` in Ruby), and the helper replayed the conversation on a 404 error. The job must send the empty-`messages` continue request and the replay itself.

If the job connects to MCP servers or uses a container, include `mcp_servers` and `container` in every request that uses them. The API retains no MCP server URL, MCP authorization token or container `id`. A refreshed token can be swapped in between requests on the same thread.